**The `active-share-change` event (Zoom Video SDK for Web)**

`active-share-change` fires in the Zoom Video SDK for Web when someone starts or stops screen sharing, and its payload is `{ state, userId }`. In the Zoom plugin's example, a `state` of `'Active'` leads the handler to attach the share view and append the returned element to a share container. Any other `state` makes it detach the share view and hide it.

```javascript
client.on('active-share-change', async (payload) => {
  const { state, userId } = payload;

  if (state === 'Active') {
    const element = await stream.attachShareView(userId);
    document.getElementById('share-container').appendChild(element);
    showShareView();
  } else {
    await stream.detachShareView(userId);
    hideShareView();
  }
});
```